Too much reasoning adds latency, and a prompt can ask Claude for less. On Claude Sonnet 5.6, start the conversation with the system prompt text in its prompting guide, because asking that model for a direct answer can produce multistep calculation errors. Otherwise, one turn is trimmed by closing the user message with `Answer directly without deliberating.` All turns are trimmed by this system prompt line: "Thinking adds latency and should only be used when it will meaningfully improve answer quality, typically for problems that require multistep reasoning. When in doubt, respond directly." Both steer adaptive thinking on Claude Platform.